Omar is coding a permission dialog for a newsroom's research agent. One editor clicks "No", and another closes the dialog without picking anything. He also hopes that archiving the session afterwards will kill the sign-in link.

The dialog answers an MCP elicitation, an `agent.mcp_elicitation` event in a Managed Agents session on Amazon Bedrock (beta). His app replies through Send Events (`POST /anthropic/v1/sessions/{session_id}/events`) with a `user.mcp_elicitation_response` event, while signed in as the person who created the session. The two editors need different values in `response`. A person who says no gets `{"type": "decline"}`, and a person who leaves without choosing gets `{"type": "cancel"}`.

Archiving will not do what Omar hopes. An answer, an interrupt, an archive or a delete does not disable the link, and none of them takes back a consent.